With her sample list finished, a cancer biologist wants to start the analysis without tuning anything. She asks for the shortest command that will process her RNA sequencing data.

The nextflow-development skill in Anthropic's Bio-Research plugin gives a minimal run for nf-core/rnaseq 3.22.2 on its reference page:

```bash
nextflow run nf-core/rnaseq -r 3.22.2 -profile docker \
    --input samplesheet.csv --outdir results --genome GRCh38
```

The `-r 3.22.2` flag selects the pipeline version, and `-profile docker` selects the Docker profile. With `--input samplesheet.csv` she points to the samplesheet, the CSV file listing her samples, read files and strandedness. Output goes to the directory named by `--outdir results`, and `--genome GRCh38` names the reference genome, a parameter with no default. Because the command does not set `--aligner`, the run uses that parameter's default, `star_salmon`.